**"Rejoin URL Arrives But Rejoin Fails"**

"Rejoin URL Arrives But Rejoin Fails" is an entry on the iOS Common Issues page of the Zoom plugin for Claude, within its contact-center skill. It describes the case in which the rejoin URL does arrive yet rejoining does not succeed. The listed cause is a URL scheme mismatch or a context that has not been initialized. As the fix, the entry says to verify three things before calling the rejoin API: the URL types config, the rejoin URL settings and the context setup.